**Q: I've always assumed you have to pick one: either updates install automatically, or you check signatures before deploying. Doesn't Anthropic's Zero Trust advice contradict itself by asking for both?**

A: No, you don't have to choose. Anthropic's "Zero Trust for AI agents" guide says to treat "auto-update on" and "verify signatures before deployment" as complementary, not contradictory. The cryptographic signature check decides which changes get deployed. Signed updates from a trusted supplier should flow through automatically, while unsigned changes should be rejected outright. The guide applies this at the infrastructure layer, where it recommends automatic updates on components whose risk of an update-caused outage is acceptable.